A `cloud` environment, in the beta Claude Managed Agents feature, places the agent in an isolated Linux container that runs on infrastructure managed by Anthropic. That container, called a cloud sandbox, arrives with programming languages, databases and utilities already installed, and the agent can put them to use at once with no installation steps. The pre-installed set belongs to `cloud` environments. A self-hosted sandbox runs on the developer's own infrastructure and contains whatever the developer's worker provides.